**"Make visuals look better." goes in the `user` message**

This prompt raises the polish of visual work from Claude Opus 5.6, which keeps artifacts, webpages, and 3D scenes simple unless asked for more. Add it to the `user` message that requests the work.

```text
Make visuals look better.
```

Most visuals improved in Anthropic's testing, with illustrations and graphics gaining the most. The costs were about 15–40 percent more output tokens and requests that took considerably longer.